AI Fluency for Scientists (beta) on Claude Academy divides its material into short lessons, each taking 2 to 7 minutes. Most of them are hands-on exercises carried out in Claude. One example is lesson 18, "Try speaking out loud," a 5-minute exercise in which the learner dictates a work problem to Claude and then reads the reply.